The fix for the Android compile error `ZoomVideoSDKDelegate not found` has a second step in the Flutter troubleshooting guide of the Zoom plugin for Claude. Once the Zoom Video SDK Android dependencies have been added to the host app module, the guide says to rebuild the app with three commands:

```bash
flutter clean
flutter pub get
flutter build apk --debug
```